"Email updates from Anthropic" is a switch that Owners and Primary Owners of Claude Enterprise plans use to control Anthropic's feature, tip, and offer emails to members. To reach it, go to "Anthropic support and updates," a section that some organizations see as "Anthropic updates." To turn updates off, turn the switch off and then select "Turn off" in the dialog. To turn them back on, turn the switch on, with nothing to confirm.